A caseworker opens Claude Desktop, chooses **Sign in with your organization**, and watches a browser window open on a page that the network blocks. The help desk is puzzled, because the app was already allowed through the firewall.

With Claude for Government, sign-in happens in each user's default browser, not in the app, so the browser needs its own access. On every device it must reach three destinations:

- the Claude for Government host
- the Claude for Government sign-in service, a separate host that the agency's Anthropic representative provides
- the agency's identity provider

The browser starts on the host's sign-in page, then goes to the sign-in service and on to the identity provider. The help desk should allow all three, listing the host and the sign-in service by hostname on port 443.